**Decision guide: is the end-customer ZDR application the right route?**

On Claude Platform, one way for a vendor's customers (end customers) to get zero data retention (ZDR) on Covered Models is to apply to Anthropic themselves. That route is for vendors whom Anthropic told to use it. Work through these questions before you refer anyone.

**Who decides eligibility?** If you check and mark eligible end customers yourself, you are on a different route, with its own eligibility check.

**Can your end users direct or prompt the model?** If they can't, separate guidance for that case comes first.

**Do you use a cloud platform?** Cloud platforms also have their own guidance, which you read first.

**Does the customer want Enterprise Frontier Safeguards too?** Use the application route for ZDR, and follow the separate customer onboarding process for Enterprise Frontier Safeguards.

**Does the customer fit the application?** All three conditions must hold:

1. It is an established company that Anthropic can verify from public records.
2. It has a direct agreement with you.
3. It uses your product for its own internal business use.

**Does the customer buy API access from you?** Such a company has a `passthrough` user profile, and it can't get ZDR through this route.

Refer a customer, and send an enrollment link, only when it needs ZDR and is likely to qualify. Tell it which form to expect: in the Verification Portal it fills in the Enterprise Frontier Safeguards application under **Programs**, even when ZDR is the only thing it needs.